`WebSocketManager` is the keep-alive example in the Zoom plugin's WebSocket guide, in Anthropic's knowledge-work-plugins repository. On the socket's `open` event it calls `startHeartbeat()`, which sends `ws.ping()` every 30 seconds, but only while `readyState === WebSocket.OPEN`. A `pong` event is logged as confirmation that the connection is alive. On `close`, `stopHeartbeat()` clears the interval.

```javascript
startHeartbeat() {
  // Ping every 30 seconds
  this.pingInterval = setInterval(() => {
    if (this.ws && this.ws.readyState === WebSocket.OPEN) {
      this.ws.ping();
      console.log('Ping sent');
    }
  }, 30000);
}

stopHeartbeat() {
  if (this.pingInterval) {
    clearInterval(this.pingInterval);
    this.pingInterval = null;
  }
}
```